Seeing `None` in Python or Rust, `nil` in Ruby or Go, or `Optional.empty()` in Java for a read-only Claude Tag credential's paths doesn't show that the credential matches every path. The Claude Tag API, in beta for Claude Enterprise organizations only, doesn't reveal those paths, and claude.ai is the place to check them. What the SDK displays is the `null` that the API always returns for read-only credentials in `path_prefixes` (Java, PHP: `pathPrefixes`; C#, Go: `PathPrefixes`).